**Clearing out old history in one step**

Oskar, a product manager, wanted a clean sidebar under his company's new Claude Desktop third-party (3P) configuration. Dozens of old sessions had been copied in automatically, and he started deleting them one at a time.

The automatic copy of earlier third-party sessions can be undone all at once. He opens **Settings > Import & export**, finds the copy under **Import history**, and clicks **Remove**. That deletes the copied sessions along with the projects copied with them. The app won't copy them again later, so he should be sure first.

In Claude Desktop 20.24353.0 or later, **Remove** deletes a project's memory notes together with the project. It also keeps any project in which Oskar started a chat, a task, or a Code session. Copied scheduled tasks, live artifacts, designs, and slide decks aren't removed.